**Why spending can overshoot a limit**

Over one afternoon, a developer at a music archive ran a large job that wrote liner notes for thousands of albums. A monthly budget was in place, yet requests kept succeeding past it and the extra showed up in the charges. The job used Claude Models on Google Cloud (Anthropic managed), the Anthropic-run Claude API reached through a Google Cloud project.

Recent usage can take a few hours to count. Requests can therefore keep succeeding for a while after the organization passes its usage tier's monthly spend cap or a spend limit that it set. That extra usage is billed too.

A limit doesn't stop spending at the exact dollar. When a firm amount must not be exceeded, the developer can leave a margin by setting a lower limit at `platform.claude.com/spending/spend-limits` in the Claude Console.